**Q: The Egnyte listing for Claude talks about search and analysis, so the server is read-only, correct?**

That is mistaken. Although the Claude marketplace tagline for Egnyte is "Securely search and analyze your Egnyte content," the Egnyte MCP server's tool list also covers uploading and organizing. For uploads it has `upload_file` and `get_upload_url`. It has `create_folder` for folders, and `set_file_metadata` and `list_metadata_namespaces` for metadata. A sixth tool in this group, `list_projects`, concerns projects. Several of these names, including `upload_file`, `create_folder` and `set_file_metadata`, describe actions that add or change content. According to the listing, the server enforces native permissions, compliance rules, and audit logging.